**Ruby batch polling loop never exits**

*Claude API, Ruby SDK. This loop runs forever even after the Message Batch is done. Why?*

```ruby
sleep 60 until client.messages.batches.retrieve(batch.id).processing_status == "ended"
```

You are comparing a Symbol with a String. The Claude API Ruby SDK returns Message Batch statuses and types as Symbols, and in Ruby `:ended == "ended"` is false, so your condition never matches. Compare `processing_status` with `:ended`:

```ruby
sleep 60 until client.messages.batches.retrieve(batch.id).processing_status == :ended
```

Check your result handling for the same slip. A batch result's `type` is also a Symbol, so a `case` branch needs `when :succeeded` or `when :errored`; the quoted String versions won't match.